For presentations about cutting-edge technology, Anthropic's theme-factory skill offers a theme built on high-contrast colors and characterized as bold and modern. Its name is Tech Innovation. To read its definition, open the anthropics/skills GitHub repository and go to `skills/theme-factory/themes/tech-innovation.md`, where the theme's color palette, typography and recommended uses are listed under their own headings.